**Q: If I put a `system.message` first in my deployment's events, that overrides the agent's system prompt, right?**

No on both counts. In the Claude API's Managed Agents beta, a `system.message` in the `initial_events` of `POST /v1/deployments` is appended as a `role: "system"` turn and leaves the top-level system prompt in place. It adds text-only privileged context for the accompanying turn and all later turns.

It also can't go first. A request may hold at most one, and it must be the final event, immediately after the `user.message`, `user.tool_result` or `user.custom_tool_result` that it accompanies. Only models that accept mid-conversation system messages support it.

```json
[
  { "type": "user.message", "content": [{ "type": "text", "text": "Review the draft." }] },
  { "type": "system.message", "content": [{ "type": "text", "text": "Keep replies brief." }] }
]
```